**Simple follow-up turns in our Claude API coding helper spend as long reasoning as the hard ones. Must I switch thinking off for the whole conversation?**

Not as a first move. When thinking makes up most of the output, lower the effort setting, and where turns differ in difficulty, set effort per message so easy follow-ups get less while hard turns keep more. Turning thinking off entirely is available, but it is the steepest trade. Either route is a direct trade of capability for speed, so your eval has to show that quality held. When you time the change, look at both the typical wait and the slow tail, the small share of tasks that take longest.